**Q: Some of my leases never mention a deposit. I ask Claude for that field anyway, so what should it write when the contract is silent on it?**

Tell it what to write. The guided sublease summary prompt in the Claude Cookbook's summarization guide, a Python example that defaults to `claude-sonnet-5-5`, includes this instruction:

```
If any information is not explicitly stated in the document, note it as "Not specified".
```

Your exact case appears in the guide's example. The prompt asks for start date, end date, monthly rent and security deposit under "Term and rent". For the sample sublease of office space at 2929 Arch Street in Philadelphia, the output filled in the dates and rent and returned `- Security Deposit: Not specified`, so the field stayed in the summary with a visible marker.